**Q: A colleague claims prompt caching is something you only get by hand-tuning Messages API calls, so we'd lose it on Claude Managed Agents. True?**

That is mistaken. The Claude Managed Agents harness, the pre-built agent loop and runtime that operates Claude as an autonomous agent, supports prompt caching as a built-in feature. It also has built-in compaction and other performance optimizations. Their purpose is to keep the agent's outputs both efficient and high in quality. Moving a workload to Managed Agents, which is in beta, therefore does not mean giving up caching, since these optimizations come with the harness itself.